One-to-many describes how Claude Enterprise organizations are usually arranged: several linked organizations can sit beneath the same higher-level entity, and an organization normally belongs to such an entity. That entity is called the parent organization. When a description of an Enterprise Admin API key says the key reaches "all linked organizations," it means the organizations held by that parent.